A chat bot that repairs scripts for a game modding community decides whether Claude has finished by searching replies for the word "fixed". The guess is unreliable, and the Messages API offers a proper signal: the `stop_reason` field on each response.

Consider a syntax error repair with `claude-opus-5-6` and the text editor tool (`str_replace_based_edit_tool`), which lets Claude view and modify files. The first response asks to `view` the file and has `stop_reason: "tool_use"`. The second asks for a `str_replace` edit and also has `stop_reason: "tool_use"`. In both cases the application runs the command and sends back a `tool_result` block with the outcome.

The last response contains a text explanation of the fix and has `stop_reason: "end_turn"`. The bot can therefore keep running file commands on `"tool_use"` and post Claude's explanation to the channel on `"end_turn"`.